`CLAUDE.md` is the project file that Claude Code sessions start from automatically, holding a repo's build commands, architecture, and conventions. It should be kept under two screens long. The reason for that limit is the file's role: it is a cheat sheet, not documentation. Running `/init` once in the repo has Claude write the file.